Risk detection in self-hosted Claude Managed Agents has known limits. Its reviews are performed by Claude Haiku 5.5, which can be wrong in either direction: it can miss risky behavior, and it can flag a session by mistake. Checks also skip very large sessions. Finally, some servers can't run risk detection at all, so check availability for your server.